**Q: I remember every custom skill needing a `skill_*` ID on the agent before it could be used. Still the only route?**

There's a second route. A skill is a folder with a `SKILL.md` file that gives an agent domain expertise, and Claude Managed Agents (beta) can pick skills up from a GitHub repository mounted on the session. Put them in the repository's root `.claude/skills` directory and they live with your code base. You skip the upload, and you skip the entry in the agent's `skills` array (`Skills` in C# and Go).

The convenience has a cost: the platform loads these skills when the session starts, with no review step in between. Mount only repositories you trust. On Amazon Bedrock the arrangement differs, since agents there get skills from folders, without the Skills API or a GitHub repository.